The authorization URL of Sign in with Claude (Claude Platform, beta) has eight query parameters. This Python code generates the random values, including the PKCE (Proof Key for Code Exchange) code verifier and its challenge, and encodes them. `CLIENT_ID` and `REDIRECT_URI` hold the app's client ID and redirect URI, and the verifier is not included in the query.

```python
import secrets
from urllib.parse import urlencode
from authlib.oauth2.rfc7636 import create_s256_code_challenge

state = secrets.token_urlsafe(32)
nonce = secrets.token_urlsafe(32)
code_verifier = secrets.token_urlsafe(64)
code_challenge = create_s256_code_challenge(code_verifier)

query = urlencode(
    {
        "response_type": "code",
        "client_id": CLIENT_ID,
        "redirect_uri": REDIRECT_URI,
        "scope": "openid email",
        "state": state,
        "nonce": nonce,
        "code_challenge": code_challenge,
        "code_challenge_method": "S256",
    }
)
```